`Request too large for the API's 32MB request limit` is the Claude Code message for a direct Claude API request whose messages alone exceed the limit. It adds `compacting cannot make it fit`, and Claude Code does not retry. To recover, press Esc twice and step back past the turn that added the large content, or run `/clear` to start fresh. In non-interactive mode, the text instead advises reducing the input or starting a new session.